**`/telegram:configure`**

`/telegram:configure` is a user-invocable skill named `configure` in the Telegram plugin of Anthropic's claude-plugins-official GitHub repository. The plugin connects a Telegram bot to a Claude Code session, and this skill sets up that channel by saving the bot token and reviewing the access policy. Its description lists when to use it: the user pastes a Telegram bot token, asks to configure Telegram, asks "how do I set this up" or "who can reach me," or wants to check channel status.